**Troubleshooting a not-found response from the Claude Tag API**

Wrong IDs and a missing or mistyped `anthropic-beta` header are the first things to rule out when the Claude Tag API (beta, Claude Enterprise plan) answers `404` without an error code. For a channel set-up request there are two more checks: Claude's Slack app must be installed, and it must be able to see the channel. To tell whether an error has a code at all, look in the response at `error.details.error_code`, the field that some errors fill in.